`/brand-voice:enforce-voice`, a command in Tribe AI's Brand Voice plugin for Claude Cowork, pairs a writing step with a checking step. Claude first generates the requested content while applying four kinds of guidelines from the user's brand: voice, tone, messaging and terminology. The next step has Claude validate that output against the brand's do's and don'ts.